# Configuration review: built-in browser settings for Claude Desktop on third-party (3P)

An administrator who doesn't use the Enterprise Admin Console proposes these managed configuration values for a trial. The stated goal is that users approve every site before Claude acts on it.

| Key | Proposed value |
|---|---|
| `builtinBrowserEnabled` | `true` |
| `autoModeEnabled` | `false` |
| `disableBypassPermissionsMode` | not set |
| `builtinBrowserDefaultDomainPolicy` | `block` |

**Comment 1.** `builtinBrowserEnabled` is correct. The browser is off by default and turns on after Claude Desktop restarts. The same setting appears in the in-app configuration window, under **Built-in browser** in **Capabilities**. Console-managed organizations would use the console instead.

**Comment 2.** The goal needs two keys. Keep `autoModeEnabled` at `false` and also set `disableBypassPermissionsMode` to `true`. Accept the trade-off knowingly, because the safety classifier no longer reviews Claude's site actions once `autoModeEnabled` is `false`. If limiting the sites that open without a question is enough, restrict sites instead.

**Comment 3.** Should the team keep Auto mode available, the reviewer changes over time. Once Claude Code's built-in safety check ends, your model provider reviews site actions in **Manual**, **Accept edits**, and **Auto mode**, and an action that gets no review waits for the user's approval or doesn't run. The `block` value brings an exception: on sites listed in `builtinBrowserAllowedDomains`, some actions in Manual and Accept edits mode can run without a review.

**Comment 4.** Ending the trial removes data. Turning the browser off makes the app delete saved tabs and visited addresses. A sign-out deletes those too, along with the pane's sign-ins and cookies, when the app can't tell from the sign-in who the user is, as with AWS SSO or an API key.